**Reading past the colon when the command refuses to run**

Jae-won spent the morning in Claude Code's plan mode, thinking through a refactor of a booking system. When he tries to open a pull request, Claude Code prints a line that begins `/ship didn't start:` and he assumes that his installation is broken.

That opening doesn't point to one single cause. With `/ship`, the Claude Code command that opens a pull request or merge request, the words after `/ship didn't start:` say what to check. `/steward`, which starts Claude's ongoing work on an open pull request, uses the same pattern with `/steward didn't start:`.

Plan mode is one example of a cause. Since Jae-won's session is still in plan mode, he leaves plan mode and then runs `/ship` again.